**Q: Three files: my private operator rules, the user's own style guide, and a team-editable `CLAUDE.md`. Which goes where?**

Placement in a Claude API conversation depends on who controls the file and whether the user expects Claude to trust it.

Your rules file, which only you control, can go in a `role: "system"` message on a model that accepts system messages. Load it once, and append each updated version as it changes.

The style guide, which your user expects Claude to follow, can go in a user message.

The `CLAUDE.md` is the one to examine. If others can edit it and your user wouldn't expect Claude to trust it, send its text only in a `tool_result` block, because of indirect prompt injection.